**Computer use: what the feature does**

Computer use is a beta feature included in Anthropic's new Claude models. It lets developers direct Claude to operate a computer the way a person does, through four kinds of action: interpreting screen content, moving a cursor, clicking, and inputting text. Access is currently limited to commercial customers on the Anthropic API, where a developer has to build and enable the feature.